**`/chrome` lists the extension as "Not detected". What does Claude Code want from me?**

That status means the Claude in Chrome extension is either not installed or currently disabled. Open your browser's extensions page:

```text
chrome://extensions
```

If Claude in Chrome is listed but switched off, enable it. If it's absent, install it from the Chrome Web Store; Claude Code needs version 1.0.36 or later.

One first-run detail helps here. Claude Code installs a native messaging host configuration file when you first enable Chrome integration, and Chrome reads that file at startup. Restart Chrome if the extension isn't detected on your first attempt.